A skipped status is not a pass. Maintainers checking an outside contributor's fork pull request will see it on every job that calls Claude, and for some of those jobs the run happens later, on `main`, once the pull request has been merged. The ones that run then are in `test-*.yml`; `claude-review.yml` is another that appears as skipped on the pull request. The caution comes from CONTRIBUTING.md for Claude Code Action, in anthropics/claude-code-action.